**Why `opus` or `sonnet` may not give the expected model on Microsoft Foundry**

A team running Claude Code through Microsoft Foundry can select the alias `opus` or `sonnet` and get a version older than the latest release, or one that their account cannot use yet. This happens because an alias with nothing pinned falls to the default that Claude Code has built in for Microsoft Foundry, which does not always track the newest release or match what the account offers. The remedy is model version pinning: for every deployment, fix specific versions by giving variables like `ANTHROPIC_DEFAULT_SONNET_MODEL` the deployment's name.